**The two required fields of a custom tool**

Giving the model a tool of your own in the Claude beta Messages API takes two required fields. One is the `name` used in `tool_use` blocks, limited to letters, digits, underscores and hyphens, 1 to 128 characters long (`^[a-zA-Z0-9_-]{1,128}$`). The other is `input_schema`, the JSON schema for the `input` that the model will produce. It must have `type: "object"`, while `properties` and `required` can be left out.

```json
{"name": "list_items", "input_schema": {"type": "object"}}
```

This example omits the tool's `type`, which is optional and otherwise `"custom"` or null. The object is called `BetaTool`.